An insurance-quoting team's connector fails in Claude, and the tunnel's pods all look ready. The developer suspects the encrypted leg of the path but doesn't know what to look for.

After the tunnel client's connection, the second point to check in a Claude Enterprise MCP tunnel is the TLS handshake between Anthropic and the proxy. When it fails, the proxy logs `tls handshake failed` or `refused inner TLS handshake`. On Helm, with the name `mcp-tunnel`, read the last 15 minutes of the proxy's log:

```bash
kubectl -n mcp-tunnel logs -l app.kubernetes.io/component=gateway -c mcp-proxy --prefix --tail=-1 --since=15m
```

Either message places the failure at the handshake. The next point to check is the proxy's routing to the MCP server. For a research preview tunnel in claude.ai, release 3.0.0 or later is required.